**Structured outputs on Claude Platform**

The feature named structured outputs takes a JSON schema, which is a description of the fields and types a JSON value must have, and makes Claude's response follow it. The developer supplies that schema as part of the API request, next to the model and the messages. If the schema lists `invoice_number` as a string and `paid` as a boolean, the reply follows that layout. On Claude Platform the feature has stable status.